On Monday morning, Helga's dashboard for flagged Claude messages stops loading items and shows HTTP 400 errors. She is an infrastructure engineer, and her first guess is that a recent deploy broke the request format.

Her dashboard uses Get Review Item, `GET /v1/compliance/review/items/{item_id}`, a beta Compliance API endpoint in the Claude API. A 400 from it may include a code in `error.details.error_code`, and that field is the place to look first. Three codes share one meaning:

- `cmek_key_disabled`
- `storage_bucket_unreadable`
- `customer_storage_refusal_unattributed`

Each of them means that access to your encryption key or storage bucket was refused. If Helga finds one of these values, her investigation moves from the request code to her organization's encryption key and storage bucket. Logging `error.details.error_code` in the dashboard makes the cause visible next time.